**Q: IRA sells and RMDs in Claude's portfolio-rebalance-review skill: any rule?**

There is one. The skill, part of Anthropic's Claude for Financial Advisors plugin, tells Claude to check RMD (required minimum distribution) status before an IRA sell appears in the draft rebalance plan. The plan must not create a distribution shortfall. When a sale is needed, Claude is to prefer using an already-required RMD as the funding source over an unrelated one. The rule belongs to Step 4, Rebalance Prep, which produces a draft plan for the advisor to weigh.